**Q: Doesn't the Claude SDK always put the API key in `X-Api-Key`? Our proxy is built on that assumption.**

That assumption is outdated. SDK and `ant` CLI releases that send API version `2026-10-21` by default put the API key in a different header:

```
Authorization: Bearer <your API key>
```

A proxy or gateway that reads only `X-Api-Key` won't find the key on those requests, and the result is a 401 `authentication_error` even though the key itself is valid. The fix belongs in the proxy: change it to read the `Authorization` header.

Microsoft Foundry clients are the exception, since they don't send the key as `Authorization: Bearer`. For other clients, check which API version your SDK or `ant` release sends by default before you upgrade anything that sits behind the proxy.